Claude Code and Claude Desktop are available to government organizations through the organization's own cloud. Under that arrangement, FedRAMP High authorization depends on the region in use; Anthropic's wording is "FedRAMP High follows your region." Anthropic lists this option separately from Claude for Government, its product delivered in a FedRAMP High–authorized environment, and from the Claude API and Claude Enterprise.